"Link another account" is the control for adding a bank in Claude's Personal Finance, which is in beta on Pro, Max, and Ultra plans in the US only. On the web and Claude Desktop, it sits at the top of the Personal Finance page. On iOS and Android, tap the gear icon in the top right of the page first, then tap "Link another account." Up to 16 banks can be linked, and at that limit one must be unlinked before another can be added.